**Where should the breakpoint go in an assistant turn that starts with thinking?**

*Experienced with prompt caching, new to thinking. My convention is to mark the first block of the assistant turn. With thinking on, the Claude API returns:*

```text
messages.{i}.content.{j}.thinking.cache_control: Extra inputs are not permitted
```

A response that includes thinking starts with a `thinking` block, so your convention now puts the cache breakpoint on a block that can't carry one. `cache_control` isn't allowed there, and the result is this 400 error.

Move `cache_control` to a later block. You lose nothing by doing so, because the thinking that comes before that block is cached with it. For the cache to keep matching, also hold `thinking.type` and the top-level effort steady for the whole conversation.